Veterinary staff at a chain of animal clinics look up appointment slots by asking Claude in claude.ai, and the scheduling MCP server sits behind an MCP tunnel in Claude Enterprise. The infrastructure lead wants a second Kubernetes cluster so that lookups survive an outage. She also wants to be able to swap the certificate authority (CA) later without finding that there is nowhere to put the new one.

The best practice for a tunnel that spans clusters is to share your own CA between them. A tunnel holds two CAs at most, and every install (one cluster's or host's copy of the tunnel stack) that uses a setup token adds one. With a single CA of her own serving both clusters, room remains for a CA replacement. On Helm, your own CA is held in the Secret `tunnel-ca`, a name that changes when that CA is replaced.